**Returning to a summarized conversation in VS Code or the desktop app**

Suppose you leave a long Claude Code conversation open in the desktop app or the VS Code extension's chat panel, and on your return Claude is working from a summary in place of the earlier messages. Nothing needs fixing. Claude Code swapped the older conversation for a summary during your absence, a behavior called idle compaction. It tells you so with the text `Compacted using a summary written while you were away · turn off with "idleCompaction": false in settings.json`.